Fatima handles bookings for a touring string quartet and is building a skill in Cowork that drafts venue emails. She has several test prompts and asks whether they can run together, with comparison runs and grading, or must be done one by one.

According to the skill-creator skill in Anthropic's anthropics/claude-plugins-official repository, Cowork has subagents, so the main workflow all works there: spawning test cases in parallel, running baselines, grading and so on. This differs from Claude.ai, where the absence of subagents means test cases run one at a time and baseline runs are skipped.

The skill allows one fallback in Cowork. If Claude runs into severe problems with timeouts, it is acceptable to run the test prompts in series rather than in parallel.